Next quarter's forecast for a nonprofit's internal donor-letter drafting tool has a row labeled "Anthropic safeguards fee," and the developer has to fill in a number.

The row can be set to zero and replaced. Anthropic doesn't charge for Enterprise Frontier Safeguards (EFS), a beta feature on Claude Platform on AWS. The costs show up on the cloud provider's bill: storage, reads, writes, and key operations, plus network transfer where it applies. Transfer is worth estimating separately, because Anthropic reads and writes the bucket from its own regions, and that can change what the nonprofit pays. Setting the workspace's **AWS region** to `us-east-2`, as Anthropic recommends, avoids network transfer costs; it's optional, but the region can't be changed later.